# How to run the knowledge-wiki build and stop it safely

The knowledge-wiki quickstart (`managed-agents/knowledge-wiki` in the anthropics/claude-quickstarts repository) reads a set of documents once into a markdown wiki kept in a Claude Managed Agents memory store. The build is a single Managed Agents session, started from the quickstart's notebook:

```bash
jupyter lab distill_documents_into_knowledge_wiki.ipynb
```

**1. Start the build cell.** The whole build happens in one long cell named "Run the build". It prints each phase and each thread as it starts. The quickstart's setup skill, `skill.md`, has Claude tell the user to kick the cell off and check back later instead of watching it.

**2. Know what an interruption does.** If the Jupyter kernel is interrupted, the cell's `finally` block cleans up in order. It asks the agent to stop the run, waits for the run to end, and then saves the records and archives the session. Whatever had been written to the wiki store by that point stays there.

**3. Read the cell's output for an archive warning.** When the cell prints that a session was not archived, archive that session by hand. A run left open keeps spending until it reaches the budget.

**4. Find the run records.** They are written under the system's temporary directory, at `/tmp/knowledge_wiki-<uid>/runs/`, which only the user can read. Setting `COOKBOOK_RECORDS_DIR` sends them to another directory. The records never go into the repository, because they hold the contents of the documents.